**Briefing: how analytics platform findings appear in a drift analysis**

In Anthropic's Claude for Financial Advisors plugin, the portfolio-rebalance-review skill can include output from a connected analytics platform. Its template, `templates/drift-analysis.md`, attributes that output to the platform in three places.

**Risk & Scenario Analysis.** This appears only when the analytics pass ran; in the template's words, "a read that did not happen is omitted, never "pending"". Figures are quoted from the platform without recomputation and paired with the reference (for example, an assigned model) that the Data Note names. Each of three parts can also be dropped separately:

- Volatility and risk drivers. Relative risk is the active leg the platform returned, never two volatilities subtracted.
- Stress test impact. Scenarios run worst first, each as a fraction and in currency. They are hypothetical shocks on current holdings, not a forecast.
- Allocation vs. closest model. The platform's nearest match is listed by name, equity split, risk profile and link, and it is not a judgment that the household's split is right.

**Further reads.** Only reads the advisor accepted are shown, and each is the platform's finding, never Claude's. The possible lines are thematic / factor exposure, concentration and flagged issues, and wealth projection. The projection reports the platform's percentile bands, nominal and real, over the horizon it used, as a hypothetical range simulated from forward assumptions and not as a forecast or a plan result.

**Fund health.** Current Allocation is a table of asset class, value and % of household that totals 100%. Beneath it, the Fund health line carries the platform's flags for each holding as returned, including any that the concentration read returns. Every flag is marked †, with the note "flagged by [platform]; not a recommendation". No analytics pass, or no flags, means no line.